# How to give Claude a forecast tool with an optional unit in Go

Follow these steps to expose a Go function through the tool runner, a beta feature of the Claude Go SDK that runs tools when Claude calls them and handles the request/response cycle. The snippets assume `client := anthropic.NewClient()` and `ctx := context.Background()`.

**Step 1: model the input.** The SDK builds the JSON input schema by reflecting on the handler's input struct, so the tags carry the details. A `json` tag supplies each name. `required` and `enum=` values go in the `jsonschema` tag, while a description fits either there or in a separate `jsonschema_description` tag.

```go
type ForecastInput struct {
	Location string `json:"location" jsonschema:"required" jsonschema_description:"The city and state, for example, San Francisco, CA"`
	Unit     string `json:"unit,omitempty" jsonschema:"enum=celsius,enum=fahrenheit,description=Temperature unit"`
}
```

**Step 2: write the handler.** Its parameters are a context and the struct. Its results are an `anthropic.BetaToolResultBlockParamContentUnion` and an `error`. Put text in the union's `OfText` field.

```go
forecast, err := toolrunner.NewBetaToolFromJSONSchema(
	"get_forecast",
	"Get tomorrow's forecast for a location.",
	func(ctx context.Context, input ForecastInput) (anthropic.BetaToolResultBlockParamContentUnion, error) {
		return anthropic.BetaToolResultBlockParamContentUnion{
			OfText: &anthropic.BetaTextBlockParam{Text: "20°C, Sunny"},
		}, nil
	},
)
if err != nil {
	log.Fatal(err)
}
```

**Step 3: create the runner.** The tool slice leads, and the message settings follow, nested inside `BetaToolRunnerParams`.

```go
runner := client.Beta.Messages.NewToolRunner(
	[]anthropic.BetaTool{forecast},
	anthropic.BetaToolRunnerParams{
		BetaMessageNewParams: anthropic.BetaMessageNewParams{
			Model:     anthropic.ModelClaudeOpus5_6,
			MaxTokens: 1024,
			Messages: []anthropic.BetaMessageParam{
				anthropic.NewBetaUserMessage(anthropic.NewBetaTextBlock(
					"Will I need a coat in Boston tomorrow?",
				)),
			},
		},
	},
)
```

**Step 4: iterate.** Range over `runner.All(ctx)` and test the error that accompanies every message.

```go
for message, err := range runner.All(ctx) {
	if err != nil {
		log.Fatal(err)
	}
	fmt.Println(message)
}
```